The Oak National Academy connector is a listing in the Claude marketplace, presented with the tagline "Free, national curriculum-aligned Oak teaching resources". It brings Oak National Academy's free, fully sequenced resources for England's national curriculum into conversations with Claude. A user connects it with the listing's "Add to Claude" link, after which Oak's teaching material becomes available for Claude to draw on.